**Q: I clicked "Email me a sign-in link" in Claude for Government and got the "Check your email" page, but nothing arrived. Doesn't that page mean it was sent?**

Not necessarily. The **Check your email** page shows up regardless of whether a link went out, so it confirms nothing.

Check whether your request qualifies. The single-use link to the web portal is meant for Primary Owners and tenant administrators, and the rules depend on your tenant's domains. While the tenant has no verified domain, tenant administrators are the only people who can receive a link. Once at least one domain is verified, the request has to use an email address on one of those verified domains.